**I assumed every parent-level setting change reaches each linked organization's Compliance API Activity Feed. Most seem to be missing. What's the rule?**

Only four security setting changes are copied from the parent organization, each to every linked organization that the setting applies to:

- `org_sso_toggled`
- `org_domain_sso_enforcement_updated`
- `org_connector_domain_guard_updated`
- `org_compliance_api_settings_updated`

The only other copied types are sign-ins and sign-outs (`sso_login_succeeded`, `magic_link_login_succeeded`, `social_login_succeeded`, `user_logged_out`) and failed sign-ins (`sso_login_failed`, `magic_link_login_failed`). No other activity type gets a copy.

One exception applies: when someone changes the setting from a particular organization's settings page, that organization holds the original activity rather than a copy. Copies also do not exist for activities from before December 2026.